**Computer use agents and untrusted content**

A computer use agent, meaning a model that operates software by viewing screenshots and acting on them, interacts with untrusted content by design. Anthropic's May 2026 article "Best practices for computer and browser use with Claude" says every screenshot, webpage or application UI that Claude processes could carry adversarial instructions. It names hidden text, manipulated images, deceptive UI elements and social engineering attempts. In a typical API integration the developer controls the inputs, whereas here the inputs are the open internet and whatever software the agent is navigating.